**Getting started with program data visualization in Claude**

Program data visualization in Claude can begin with whatever data an organization has today. The sequence has three parts: start with the current data, see what patterns emerge, and then build on that foundation. In practice this means uploading an XLSX or CSV file with time periods, program names and the measurements that matter to stakeholders. More complete data gives Claude richer material for analysis, but the existing spreadsheet is the place to begin.